Jonas pinned a Fable model for his studio's game developers by setting `ANTHROPIC_DEFAULT_FABLE_MODEL`. In Claude Code's model menu, the row now shows a long raw ID and a generic description, and he would like wording that his team understands.

Both labels in the `/model` picker can be changed. `ANTHROPIC_DEFAULT_FABLE_MODEL_NAME` sets the display name for the pinned Fable model. If it is unset, the row shows the model's name when Claude Code recognizes the pinned ID, and the pinned ID itself otherwise. `ANTHROPIC_DEFAULT_FABLE_MODEL_DESCRIPTION` sets the description, and without it the row shows a default that begins `Custom Fable model`.

```json
{
  "env": {
    "ANTHROPIC_DEFAULT_FABLE_MODEL": "your-fable-model-id",
    "ANTHROPIC_DEFAULT_FABLE_MODEL_NAME": "Studio Fable",
    "ANTHROPIC_DEFAULT_FABLE_MODEL_DESCRIPTION": "Pinned for engine work"
  }
}
```

Jonas commits this in `.claude/settings.json` so that everyone in the project gets the labels.